Searching the Zoom Scheduler scopes for one named after teams turns up nothing in `granular-scopes.md`, the granular OAuth scope reference of the Zoom plugin for Claude. Team listing instead reuses the pair assigned to "Get schedules", namely `scheduler:read:get_schedule` or `scheduler:read:get_schedule:admin`. The endpoint that borrows those scopes is called "List team".